**Q: People upload half-finished specs to our Claude assistant. What could the role prompt say about cases where a document is ambiguous?**

Anthropic's AcmeBot example, a role prompt for an enterprise chatbot that analyzes technical documents, covers uncertainty in two places in its user turn. The general rule reads:

```text
- If unsure, ask for clarification before proceeding
```

A scenario guideline then handles the unclear document specifically:

```text
- If unclear on a doc: "To ensure accuracy, please clarify section 3.2..."
```

The rule tells Claude to request clarification first and continue afterward. The sample reply demonstrates how the request sounds in character, with a stated reason ("To ensure accuracy") and a pointer to one particular part of the document. You can adapt both lines for your spec reviews.